**`claude --debug` for MCP authentication**

`claude --debug` enables debug mode in Claude Code, and plugin-dev's MCP authentication reference uses it to investigate authentication with Model Context Protocol servers. The things to look for are authentication header values (sanitized), OAuth flow progress, token refresh attempts and authentication errors. The reference also suggests a separate test with `curl` against the server's endpoint, which should return 200 OK.

```bash
claude --debug
```

```bash
curl -H "Authorization: Bearer $API_TOKEN" \
     https://api.example.com/mcp/health
```